Six Zoom APIs deal with legal holds on chat history. Three of them only read: listing the matters, listing the files for a given matter, and downloading those files. An app that needs only these can use the classic OAuth scope `chat_history_legal_hold:read:admin`. The other three change matters by adding, updating or deleting them, and they come with `chat_history_legal_hold:write:admin`, which carries all six. The Zoom plugin for Claude (anthropics/knowledge-work-plugins) records both scopes in its oauth skill's `classic-scopes.md` reference.